**Q: What should a tool description actually say? I've been writing one-word labels for my Messages API tools.**

Write each description so that it tells Claude when to use that tool. In tool use with the Messages API, you define the tools, Claude calls one, and your code runs it. A one-word label names the tool but says nothing about the situations that call for it.

Claude picking the wrong tool is one of the common problems that appear once basic tool use works, so check whether each of your descriptions states when its tool applies. The Claude Academy course "Tool use with the Messages API" lists writing this kind of description first among the skills it teaches.